A possible rise in cost for Claude Code users working in plan mode arrived with version 2.1.326 on November 16, 2026. The reason was the choice of model for one task: from that version, the model that was answering you, such as Opus with `opusplan`, was also the one used for it. The task in question was automatic compaction in plan mode.